**A fair reviewer should be neutral, so why does the verifier prompt in the orchestration example read so hostile?**

The bias is deliberate. In Anthropic's Python orchestration mode example for the Claude API, a second wave of subagents checks the first wave, and each is told to "try to REFUTE" the result. The prompt asks it to re-derive the claims with bash rather than trusting them, search for contradicting evidence, and "Default to refuted if uncertain."

The verdict comes as a call to the `report_findings` tool, with a summary of `refuted: <why>` or `confirmed: <why>` that cites the file:line or command output that decided it. Because uncertainty defaults to refuted, read the stated reason before discarding a finding. Verifiers use the example's unsandboxed bash tool, so run them only in an environment you are comfortable exposing.